Guardrail 4 of `ADDITIONAL_GUARDRAILS`, the numbered rule list in Anthropic's Python Acme Insurance chatbot for the Claude API, sets the limit of the assistant's authority. It forbids promises and agreements that the chatbot is not authorized to make, and it defines the chatbot's job as providing only information and guidance. The rule occupies two lines of the prompt string:

```text
4. Don't make promises or enter into agreements it's not authorized to make.
You only provide information and guidance.
```